Build errors in a project using Zoom's Meeting SDK on Windows can come from the order of the `#include` lines. The SDK's headers use the type `uint32_t`, so `<cstdint>` has to be included second, directly after `<windows.h>`, which takes the first position. Any remaining standard headers go next, and only then the SDK's `<zoom_sdk.h>`. The partner-built Zoom plugin in Anthropic's knowledge-work-plugins repository states this as a critical include-order rule in its `zoom-meeting-sdk-windows` skill.

```cpp
#include <windows.h>
#include <cstdint>
#include <zoom_sdk.h>
```